**Release sequence: where Claude works and where the credentials are**

The release workflows of the anthropics/claude-agent-sdk-python repository keep Claude apart from the publishing credentials. CLAUDE.md, the repository's project file, describes the arrangement and says to keep it that way.

**Before anything runs.** The publishing credentials are PyPI upload rights and the deploy key. They are held by two jobs in `build-and-publish.yml`, named `publish` and `release`, and neither job calls Claude.

**The upload to PyPI.** Upload rights come from trusted publishing, which PyPI grants only to jobs in the `production` environment. For that reason, jobs that call Claude are kept out of `production`.

**After the upload.** Claude writes the changelog in `generate-changelog.yml`. That job has none of the publishing credentials, and it runs once the upload to PyPI has happened.

**The handoff.** The `release` job takes a single file from the changelog job, `CHANGELOG.md`, and nothing else. Both jobs refuse the file unless it is plain text with no credential-like strings in it.

**Throughout.** Two general rules in CLAUDE.md apply to these workflows as to every other one in the repository: each workflow's `permissions:` block stays minimal, and tokens or environment variables are never printed in workflow logs.